# Scoring whether generated Python has valid syntax

An evaluation of Python code generated by Claude needs a test of whether that code parses. The `ast` module supplies one: `ast.parse` turns the stripped output into an abstract syntax tree, and it raises `SyntaxError` when the syntax is invalid. Scoring the tree-building success as 10 and the exception as 0 produces the helper that code-based grading calls `validate_python`:

```python
import ast

def validate_python(text):
    try:
        ast.parse(text.strip())
        return 10
    except SyntaxError:
        return 0
```